A finance intern has been told to keep query spending down, yet she wants to glance at a few rows of a large invoices table to see what the values look like. The BigQuery REST API has a method for that, `tabledata.list`, which reads rows in storage order with no query cost:

```
GET /projects/{p}/datasets/{d}/tables/{t}/data
```

The endpoint reference in the bigquery-api skill of the bigquery plugin (anthropics/claude-tag-plugins) lists its parameters as `maxResults`, `pageToken`, `startIndex` and `selectedFields`. One rule applies when moving through the rows: a request uses `pageToken` or `startIndex`, not both. Since the rows come back in storage order, the intern sees them as the table stores them rather than sorted by invoice date or amount.